An older Claude Security plugin scan report in Claude Code can still be used for patches after you have made new commits. The condition is that the commit which was scanned is in your current history. When it isn't, the plugin offers a fresh scan, and you should take that offer. The report's revision stamp, `CLAUDE-SECURITY-REVISION-<commit>.json`, records which commit the scan covered.